When a Claude Code managed settings mode is expressed as a parameter in the beta Claude API, its `type` field holds either `"organization"` or `"rbac_groups"`. The first value belongs to the object `BetaClaudeCodeManagedSettingsOrganizationModeParam`:

```json
{ "type": "organization" }
```

The second value belongs to the object `BetaClaudeCodeManagedSettingsRBACGroupsModeParam`:

```json
{ "type": "rbac_groups" }
```

These two objects are the alternatives that make up the parameter type `BetaClaudeCodeManagedSettingsModeParam`.